Values for `mount_path` follow two rules in Claude Managed Agents, a beta feature. This field chooses where an uploaded file is placed in a session's sandbox. First, the value should be absolute, which means that it begins with `/`. Second, any parent directories named in it are created automatically. The Python entry below has the leading slash and relies on the platform to create `reports` and `q3`:

```python
{"type": "file", "file_id": "file_def456", "mount_path": "/reports/q3/summary.md"}
```

The file lands at `/mnt/session/uploads/reports/q3/summary.md`, since the value is rooted under the uploads directory.